**Q: Our company is on a Claude Team plan. I assumed I'd cap Claude Code spending in the Claude Console, but is that the right place?**

For your setup it isn't. On Claude for Teams and Enterprise plans, Claude Code spend is handled in claude.ai. To put a ceiling on it, go to **Organization settings > Usage**, at claude.ai/admin-settings/usage, and set spend limits there.

The Console's organization and workspace spend limits are the controls for organizations that use Claude Code through the API. If your company mixes both sign-in methods, each developer is metered by whichever one they authenticated with, so the claude.ai limits are the relevant ones for people who signed in through the Team or Enterprise plan.